**Why AI answers come out generic, and how scientists fix that**

Generic answers are the usual result when an AI knows nothing about the work in front of it. The remedy is to supply background on the research, the methods and the goals, and to keep that background available from one session to the next. Scientists learn this in the Claude Academy beta course AI Fluency for Scientists, in the section called "Give AI the context and goals it needs."